**I've set up the second-reviewer requirement for Claude Tag's pull requests. But suppose both people approve and then Claude pushes another commit. Do the old approvals still count?**

They can carry over unless you enable one more GitHub setting: dismissing stale approvals when new commits are pushed. With that turned on, an approval given earlier doesn't extend to a later push.

Enable it whichever route you took to require a second person on the pull requests that Claude Tag authors. It goes with GitHub's built-in requirement for two approving reviews, and equally with a custom status check that fails on Claude's pull requests until two people have approved. Both of those routes are set in a branch protection rule or ruleset on each branch Claude opens pull requests against.